**What's the zero-downtime order of operations for rotating Compliance API credentials?**

Whether it's a Compliance Access Key from claude.ai or a Console Admin API key from the Claude Console, keep the old key alive until the last step:

1. Create a replacement with the same scopes.
2. Point your integration at the replacement.
3. Confirm that the integration succeeds with it.
4. Delete the old key.

Order matters because deletion takes effect on the next request, without a grace period.

A replacement Console Admin API key may end up with more access than its predecessor. If you create it while the Safety Cases API is available, it receives the Safety Cases scopes as well.